# Reference: the `claude_args` input of Claude Code Action v1.0

`claude_args` is the input of Claude Code Action (`anthropics/claude-code-action`) v1.0 that gives a GitHub workflow direct access to Claude Code CLI arguments. It is written as a multi-line YAML string:

```yaml
claude_args: |
  --max-turns 15
  --model claude-4-0-sonnet-20250805
  --allowedTools Edit,Read,Write,Bash
  --disallowedTools WebSearch
  --system-prompt "You are a senior engineer focused on code quality"
```

## Common options

| Flag | Purpose |
| --- | --- |
| `--max-turns` | Limits conversation turns, as in `--max-turns 10` |
| `--model` | Specifies the Claude model |
| `--allowedTools` | Enables specific tools, such as `Edit,Read,Write` |
| `--disallowedTools` | Disables specific tools, such as `WebSearch` |
| `--system-prompt` | Replaces the entire default system prompt |
| `--append-system-prompt` | Appends to the default system prompt |
| `--mcp-config` | Adds MCP server configuration |

## The two system prompt flags

These flags have similar names but different effects. With `--system-prompt`, the supplied text takes the place of the whole default prompt. With `--append-system-prompt`, Claude Code's built-in prompt is kept and the supplied text is added to it. Text from the v0.x `custom_instructions` input belongs in `--append-system-prompt`, which matches how v0 behaved.

## Custom MCP servers

Servers that v0.x workflows declared through the `mcp_config` input are now passed with `--mcp-config`. The flag accepts the configuration in two forms. One is inline JSON wrapped in single quotes:

```yaml
claude_args: |
  --mcp-config '{"mcpServers": {"custom-server": {"command": "npx", "args": ["-y", "@example/server"]}}}'
```

The other is the path of a file that holds the configuration:

```yaml
claude_args: |
  --mcp-config /path/to/mcp-config.json
```